# Worked example: counting Message Batches page by page with a short timeout in Java

An operations script built on the Anthropic Java SDK needs to log how many pages of Message Batches the Claude API returns while printing each batch. It should also give up on slow calls much sooner than the 10-minute default for non-streaming requests.

```java
import com.anthropic.client.AnthropicClient;
import com.anthropic.client.okhttp.AnthropicOkHttpClient;
import com.anthropic.models.messages.batches.BatchListPage;
import com.anthropic.models.messages.batches.MessageBatch;
import java.time.Duration;

void main() {
    AnthropicClient client = AnthropicOkHttpClient.builder()
        .fromEnv()
        .timeout(Duration.ofSeconds(30))
        .build();

    int pages = 0;
    BatchListPage page = client.messages().batches().list();
    while (true) {
        pages++;
        for (MessageBatch batch : page.items()) {
            IO.println(batch);
        }
        if (!page.hasNextPage()) {
            break;
        }
        page = page.nextPage();
    }
    IO.println("Pages: " + pages);
}
```

The file is a JDK 25 compact source file; the API calls are the same on Java 8 and later.

Counting pages requires seeing them individually, so the script pages manually. `items()` exposes the results of the current page, `hasNextPage()` says whether another follows, and `nextPage()` retrieves it.

The `java.time.Duration` sits on the client builder because it should be the default for all method calls. That client makes no streaming requests, which matters because a whole-request timeout also ends longer streams. To limit only one call, a program passes `com.anthropic.core.RequestOptions`, as in `client.messages().create(params, RequestOptions.builder().timeout(Duration.ofSeconds(30)).build())`.

No retry code appears. By default the SDK makes up to three attempts, the first plus two retries, after a connection error, a timeout, a 408 Request Timeout, a 409 Conflict, a 429 Too Many Requests, or a 5xx server error.